Fatima has finished the SAML settings for Claude in PingOne at the architecture firm where she handles IT. Only the design and project staff are meant to use the firm's Claude Team plan, and she has not yet told PingOne who those people are or switched the app on.

The final step of PingOne single sign-on setup for Claude handles both. Under Populations, she assigns the user population that should access Claude. She then enables the application and clicks "Save." This step comes last whichever account type is involved. On Enterprise plans and eligible Console organizations it follows the SCIM provisioning step, and on a Team plan like Fatima's, where SCIM is skipped, it comes right after the SAML configuration.